**Q: Looks to me like ralph-loop bumps its counter through a temp file and `mv` so the update is atomic. Am I reading it correctly?**

Yes, that is what it does. The ralph-loop Claude Code plugin's `hooks/stop-hook.sh` computes the next iteration number, uses `sed` to rewrite the `iteration:` line of the state file `.claude/ralph-loop.local.md` into a temp file named `${RALPH_STATE_FILE}.tmp.$$`, and then moves the temp file over the original:

```bash
NEXT_ITERATION=$((ITERATION + 1))

# Update iteration counter
TEMP_FILE="${RALPH_STATE_FILE}.tmp.$$"
sed "s/^iteration: .*/iteration: $NEXT_ITERATION/" "$RALPH_STATE_FILE" > "$TEMP_FILE"
mv "$TEMP_FILE" "$RALPH_STATE_FILE"
```

The plugin-dev toolkit's `real-world-examples.md` describes this step as incrementing the iteration atomically, and gives the reason for the temp file and move pattern: it prevents corruption if the process is interrupted.